**Troubleshooting: two problems that surface once customers use a Linked billing app**

Both entries below concern web applications that use Linked billing in Claude Platform OAuth. Claude Platform OAuth is a Beta Service, meaning prerelease software whose endpoints, parameters, and behavior can change during the beta. It might not be suitable for production use.

**Symptom 1: Support staff can't follow what customers describe.** One customer writes about a page that asked for approval, another mentions a spend cap, and a third forwards an email. The support team knows only the application's own screens and treats the tickets as unrelated.

*Cause:* All three belong to Linked billing. Customers of an app that uses it see an approval page, and spend caps and emails are also part of their experience.

*Fix:* Learn those three things and teach them to whoever answers tickets. Knowing the approval page, the spend caps, and the emails is what lets a developer support these customers. Anthropic's page "What your customers see" covers them. Because behavior can change during the beta, review internal notes against it from time to time.

**Symptom 2: The Linked billing button looks wrong in the navigation bar.** Customers send screenshots in which the button's text isn't the specified `#141413` on the light button.

*Cause:* A rule in the application's own style sheet, such as one for `.nav a`, can override the button's styles.

*Fix:* Write the rule so that it skips elements with the `claude-button` class:

```css
.nav a:not(.claude-button) {
  color: #0B5FFF;
}
```

Only two aspects of the button's look may be changed: its size, and the choice between light and dark. The font, the colors, and the logo's size relative to the words stay as specified.